**Q: Cobrowse session doesn't come back after the customer refreshes the page. Cookies?**

Third-party cookies are the first thing to check. The zoom-cobrowse-sdk skill, which ships in the partner-built Zoom plugin in the `anthropics/knowledge-work-plugins` repository, says third-party cookies must be enabled for refresh reconnection in the Zoom Cobrowse SDK. Refresh reconnection is the SDK's ability to recover a session after a page reload, which the skill describes as working within a 2-minute window. The skill also warns that a browser's privacy mode may limit certain features. If you are testing in a private window or in a browser that blocks third-party cookies, look at those settings before debugging your own code.